**`StreamableHTTPClientTransport` for HTTP self-checks**

`StreamableHTTPClientTransport`, from `@modelcontextprotocol/client`, is the transport that a self-check script uses to reach an HTTP MCP server built with v2 of the MCP TypeScript SDK. It takes the place of `StdioClientTransport`. The Node/TypeScript SDK v2 guide of Anthropic's mcp-builder skill says to start the server first and then connect to its `/mcp` URL.

```bash
TRANSPORT=http npm start
```

```typescript
await client.connect(new StreamableHTTPClientTransport(new URL("http://127.0.0.1:3000/mcp")));
```

In this code, `client` is a `Client` from the same package.